To simplify things, a developer at a library-catalog software firm wrote a helper that strips the customer identifier from every request of a downgraded university. The reasoning was that the identifier only mattered under the old arrangement.

That helper should go. When a platform moves a customer off Enterprise Frontier Safeguards (EFS) on Claude Platform, the requests travel through the workspace without EFS and still carry the customer's user profile ID.

What does change is how the traffic is handled. The workspace without EFS applies its own storage, retention and Anthropic Human Review settings. It doesn't use the university's own bucket or key, even if the university had them under EFS. For that reason, a customer who holds a bucket is asked before the traffic moves. The same workspace can also refuse the university's requests once its approval ends.